**How do I turn on the playground skill in Claude Code?**

Add the Playground plugin to your Claude Code configuration. The plugin's README gives this as its installation step, and doing so enables the playground skill. The plugin is found at `plugins/playground` in Anthropic's claude-plugins-official GitHub repository, which hosts the `claude-plugins-official` marketplace for Claude Code. The skill creates playgrounds, which are self-contained HTML files with interactive controls, a live preview and a prompt output. It includes four templates, named `design-playground`, `data-explorer`, `concept-map` and `document-critique`.